While wiring up a regression agent for a subscription billing screen, a developer on `claude-opus-5-5` must decide what to hand back when the model asks for page logs. The first draft dumps the whole history as nested JSON on every request.

The Claude API's browser use tool (`browser_toolset_20260801`) defines something leaner for its two log members, both disabled until enabled through `configs`. Results are text, one line per entry:

- `read_network`: the method, URL, status, MIME type, and timing of a request.
- `read_console`: a log, warning, or error entry.

Each read covers only what piled up since the previous read of the same tab, so a second read after clicking "Update card" shows just the new activity. The lines are page-controlled, so unwanted credential-like values should be redacted and very long entries truncated.